**Q: A vendor hosts our login. I figured that rules us out of offering Claude as a sign-in option for our connector. True?**

Vendor hosting doesn't rule you out. Signing in with Claude, which is in beta, requires control of your authorization server, the server that Claude asks for access to a person's account with you. Control means that you can change three things, even if a vendor hosts them:

* The authorization endpoint
* The login page
* The permission screen, where the person allows Claude to access their account

So check whether your vendor lets you modify all three. If you can't change one of them, you don't meet the requirement. Building and publishing also calls for items such as a test server and a domain of your own.